The code `approval_required` shouldn't be confused with `grant_required`, although the Admin API's External Storage attach request can return either. In Enterprise Frontier Safeguards (beta), `approval_required` concerns Anthropic's approval to turn off Anthropic Human Review. `grant_required` is about a different matter: whether Anthropic's approval for customer-owned storage, which the API calls External Storage, covers the workspace you're attaching to.